A firm administrator is deciding which office procedures can be dropped once the lawyers start keeping separate case folders in a new tool.

The `matter-workspace` skill in the litigation-legal plugin (Anthropic's claude-for-legal repository) manages those folders, and it lists four things it does not do. It does not run a conflicts check: that is the practitioner's or firm's job, and the intake captures what the user declares. It does not enforce retention, since closing archives a matter without deleting it and retention policy is out of scope. It does not auto-route outputs: the substantive skill doing the legal work decides where to write, and this skill only tells it which folder is active. Finally, it does not decide whether reading across matters is appropriate. It reads the `Cross-matter context:` flag and obeys.